Omar, an event planner, set Claude to use Chrome first, but one afternoon a venue search ran in the desktop app's side panel without any question. The next day he wrote "do this in Chrome," and that time Claude stopped to ask about switching. He can't see the pattern.

The difference is whether he named a browser. In Team and Enterprise organizations with both the built-in browser and Claude in Chrome turned on, the **Preferred browser** setting decides which one Claude opens first. When that preferred browser isn't available, Claude carries on with the other one. When the user asked for a specific browser by name, Claude checks with them before switching. So for a task that must stay in Chrome, such as one relying on Omar's existing logins, he should name Claude in Chrome in the request.